**GitHub Code Review in Claude Code**

GitHub Code Review is the Claude Code option that gives automatic code review on every pull request. It is the best choice when the goal is for each PR to be reviewed automatically. Claude Code, Anthropic's agentic coding tool, offers it as a separate option from the GitHub Actions and GitLab CI/CD integrations, which are the best fit for automating PR reviews and issue triage.